Every member who signs in to Claude Code with a Claude Console account is added to one automatically created workspace in their organization. Sign-in through Console billing relies on that workspace staying active. Because archiving is irreversible and would disable this form of sign-in for the whole organization, keep it active as long as members use Console billing for Claude Code. It is named the **Claude Code** workspace.